Viktor administers a Windows server that hosts Claude Code sessions on his company's own hardware. After an update, his startup script no longer brings the runner up. The script never said where repositories should be checked out.

Claude Code 2.1.229 (August 12, 2026) changed self-hosted runner startup on Windows to require an explicit `--base-dir`, because there is no default checkout directory on Windows. Viktor fixes the script by adding `--base-dir` with the folder he wants used for checkouts when it starts `claude self-hosted-runner`.

The same release brought a second change for these machines: self-hosted runner sessions gained support for server-supplied Claude Code hooks, matching the behavior of managed environments.